Only the flight crew at a drone light show company should be able to have Claude touch the show-control service. Their developer is tempted to switch that access on in the busy public "shows" channel, since the crew already talks there.

That would hand the access to everyone in the channel. In Claude Tag, access comes in Bundles, named sets of connectors, credentials and similar items that are attached to a Slack channel or workspace. Any member of a channel can use its Bundles through Claude, so a sensitive Bundle should be attached only to private channels.

Attaching at the workspace level is no way around this, because a workspace's Bundle reaches its channels, public and private alike. The developer attaches the show-control Bundle to a private crew channel through the Claude Tag API, a beta available only to Claude Enterprise organizations.